Support tickets at a dental-lab ordering portal often turn into confusion, because one engineer says the Claude connection is "on v1.0.0" while another says "v0.4.9". Both engineers are right about different pieces. MCP tunnels in Claude Enterprise settle this by naming each release of the tunnel stack after its Helm chart version. A release bundles three components: the Helm chart, the proxy image and the tunnel client image. Each component carries its own version and its own `sha256:` digest, so the numbers differ within one release. Release 3.0.0, from December 15, 2026, paired chart `tunnel` `3.0.0` with proxy image `tunnel-gateway` `v1.0.0` and tunnel client image `tunnel-client` `v0.4.9`. The portal's team should therefore write "release 3.0.0" in tickets and quote an image version only when discussing that single image.